# How Advolve Decided on a Model: Needs, Test and Criteria

Advolve, a small AI-native B2B Service-as-a-Software company, needed a model to act as the central orchestrator of a platform that automates the whole digital customer acquisition process. It chose Claude, which it uses through the Claude Platform. Anthropic's case study lays out the decision but does not identify which Claude model version was evaluated.

**The problem.** Co-founder João Sobreira said the main challenge was "to create a complex system connecting multiple software, platforms, and data inputs—way beyond human capabilities."

**The needs.** Sobreira listed three: robust validation mechanisms, reliable code generation support, and the ability to generate effective creative texts for copywriting.

**The test.** Advolve evaluated multiple AI models. According to Sobreira, "Claude consistently outperformed alternatives in our LLM evaluator testing." This is Advolve's report of its own testing.

**The deciding criteria.** The case study says the decision centered on five qualities of Claude:

- Advanced code generation for complex technical implementations
- Consistent reliability with lower hallucination rates
- Superior performance in technical validation tasks
- Comprehensive documentation and implementation support
- Sophisticated multi-platform workflow orchestration

**What followed.** Sobreira described the integration as straightforward, which let the team focus immediately on building its specialized workflows and features. He also said that, since Claude powers the platform's central reasoning, Advolve can efficiently manage millions of advertisements simultaneously, and he attributed that to Claude's processing speed.